Knowing what a strong result looks like comes from having done the work yourself, which is why a familiar job makes a sensible starting point with Claude for sales. At the end of a quarter, for example, gathering facts and completing the analysis for a territory review fits. Two outputs to request are a deck open to slide comments from a manager and a designed one-pager for the customer that uses the same account facts and omits internal numbers.